A developer's script that calls the Claude for Government API works from one location and fails from a client agency's network. She wants to know whether her credentials are at fault or something else is.

The status and error code answer that. A direct API call blocked by a tenant restriction returns:

- HTTP status: 403
- Error code: `tenant_restriction_violation`
- Message: `Access restricted by network policy. Contact your IT administrator.`

A tenant restriction is an allowlist that an agency's network proxy attaches to each request in the `Anthropic-Allowed-Tenant-Ids` header. Claude for Government compares the authenticated user's tenant with that list and refuses the request when the tenant is missing from it. Seeing `tenant_restriction_violation` tells the developer that her tenant is not allowed from this network, so she should raise it with the IT administrator, as the message says.